**`allowed_callers`: what are the values, and what's the default?**

The `allowed_callers` field on a Claude API tool definition says which contexts can call the tool. It belongs to programmatic tool calling, where Claude calls your tools from code running in a code execution container. The three settings are:

* `["direct"]`: Claude is guided to call the tool directly, as in traditional tool use. This is the default when the field is omitted.
* `["code_execution_20260120"]`: Claude is guided to call the tool only from within code execution.
* `["direct", "code_execution_20260120"]`: Claude may call the tool either way.

A tool definition without the field is therefore treated as a direct-call tool. Calling from code also requires the code execution tool, version `code_execution_20260120` or later, in the same request.